A principal engineer at a brokerage faces a trading application far too large for anyone to read end to end. He has been asked where it could be cut into smaller parts, and he has no map of the seams.

The architecture transformation sample scenario in Anthropic's Code Modernization Playbook describes a similar job. An unnamed financial services firm used Claude Code to decompose its monolithic trading system into microservices, which are services that can be developed, deployed and scaled independently. Claude Code analyzed millions of lines of code to identify natural service boundaries around three areas:

- order management
- risk calculation
- settlement processing

The playbook says this kind of transformation requires careful analysis of existing code, and in the scenario Claude Code performed the analysis that located the boundaries. The engineer can check whether his own system divides along comparable lines.